**Q: My UI displays a rate-limit banner from `rate_limit_event`. I treated it as a one-time signal per exceeded limit, but now it repeats while we're still limited. Should I expect that?**

Yes. Claude Agent SDK for TypeScript 0.3.260 changed `rate_limit_event` to also re-emit during an exceeded window when 429 responses repeat. The repeats come about once per 30 seconds per limit window. Their purpose is to let stream consumers refresh rate-limit state that has gone stale, so use each repeat to update what your banner shows rather than stacking up a new alert. The re-emission is tied to repeat 429s within the exceeded window, so don't rely on it as a timer that fires regardless of traffic.